**Q: I turned off Location metadata, but Claude still knew my time zone during a task. Is the switch broken?**

That result fits how the switch works. In Claude Desktop on third-party platforms (3P) 20.10192.0 or later, turning off **Location metadata** in **Settings > Privacy** stops the app from telling Claude your time zone. It doesn't hide your computer's clock, so in a task or a Code session on your computer, Claude can still find out the time zone from that clock.

One more exception applies to remote work. Code sessions on an SSH host that you started before you changed the setting are still told the time zone. Your city and region aren't passed to Claude by the app in either switch position.